Failures observed and measured in real chart-abstraction work at academic medical centers are the stated reason behind the rules of Anthropic's clinical-note-extract skill. That origin is claimed both for the rules its extraction workers follow in `rules.md` and for the completion report that `SKILL.md` assigns to the orchestrator. The eight failure modes are listed in the reference file `failure-modes.md`, which ships with the skill inside the healthcare plugin of the anthropics/healthcare repository on GitHub.